**Meeting records in one place, code in another**

Priya, a backend engineer, spends her mornings in calls and her afternoons writing code with Claude Code. The decisions that shape her code are scattered across notes from those calls, recorded conversations, email threads and her calendar, and she wants them available where she programs.

The Claude plugin marketplace has a listing aimed at this gap: Circleback, which it describes as a "conversational context integration." Conversational context here means the record of what was said and scheduled between people. The plugin carries four kinds of material directly into Claude Code: meeting notes, transcripts, emails and calendar events. For Priya, that means the notes from a morning call become something she can search and access from the same tool she uses for the afternoon's work, by installing Circleback from its marketplace page.